**Q: Our logs show `thinking` blocks from Claude Sonnet 5.6 with a signature and zero characters of text. Did our logging middleware strip the content?**

Your middleware is probably innocent. On the Messages API, Claude Sonnet 5.6 returns a `thinking` block with a signature and no text by default. That hides two things: the model's reasoning, and the progress updates it writes between tool calls.

To receive text, set `display` in the thinking configuration to `"updates"` or `"summarized"`. The field is spelled `display_` in the Ruby SDK and `Display` in the C# and Go SDKs. A request body would contain:

```json
"thinking": {"type": "adaptive", "display": "summarized"}
```

`"summarized"` returns reasoning summaries plus the progress updates. `"updates"` returns only a summary of each progress update, and it needs the `thinking-display-updates-2026-08-18` beta header.